**Which property on `PlainTextSource` holds the text?**

*I'm used to object initializers like the one on `UrlImageSource { Url = ... }` and expected to fill this one the same way.*

Pass the text to the constructor. In the Claude API's C# SDK, `PlainTextSource` takes the document's contents as its argument, and the result becomes the `Source` of a `DocumentBlockParam`, the block that adds a document to a message:

```csharp
new DocumentBlockParam
{
    Source = new PlainTextSource("The grass is green. The sky is blue."),
    Title = "My Document",
    Citations = new CitationsConfigParam { Enabled = true },
},
```

The name of the document is set with `Title`, which belongs to `DocumentBlockParam`. The `Citations` line turns on citations for this document. Place the block in the user message's `List<ContentBlockParam>`, next to a `TextBlockParam` with your question.